An auction house generates catalog entries with the Claude Messages API. Each call carries the same house style guide, followed by today's date and the details of one lot. The developer wants all these calls to reuse the guide without reprocessing it.

Prompt caching with an explicit breakpoint fits. A breakpoint is a `cache_control` field on a content block, and it belongs on the last block whose prefix (everything up to and including that block) is identical across the requests that should share a cache. Here that is the style guide. The date and lot details are a varying suffix, so they stay unmarked and come afterward.

```json
{
  "model": "claude-opus-5-6",
  "max_tokens": 1024,
  "system": [
    {
      "type": "text",
      "text": "<full house style guide>",
      "cache_control": { "type": "ephemeral" }
    }
  ],
  "messages": [{ "role": "user", "content": "<date and lot details>" }]
}
```

On Claude Opus 5.6 via the Claude API, the minimum cacheable prompt length is 512 tokens.